A craft brewery's inventory assistant keeps a single address for Claude in one environment variable, and that address includes the workspace. Now the developer is writing a housekeeping script to list workspaces, read throughput ceilings, and pull recent activity, and she plans to reuse the variable.

The script needs a second variable. On Claude Models on Google Cloud (Anthropic managed), which is the Claude API run by Anthropic and reached through a Google Cloud project, these calls go to the base URL without the workspace:

- the workspace endpoints
- the usage and cost endpoints
- the rate limit endpoints
- the Activity Feed
- the Safety Cases API (beta)

Everything on her list falls into this group. If the script later reports spending, the address stays the same but the role matters: of the three predefined IAM roles, only `roles/claude.admin` allows usage, cost, and Safety Cases API calls.